**Showing the network fee in a TRES transaction diagram**

Gas paid on a transaction appears as a 55px line hanging straight down from the left wallet circle at x=90. Its start is `node_centre_y + 46 + 2`, meaning the circle's vertical centre plus its radius of 46 plus a 2px gap. The gas label is written beside the line on the right, at x=98 with `text-anchor="start"`. Under the arrow tip, a small "network fee" pill is centred at x=90. This is how tres-tx-story, the transaction-explaining skill in the TRES Finance plugin for Claude Code, specifies the gas arrow.